When the house style changes at a grant-writing service, its developer edits the style skill and then works through a checklist: update the drafting agent, then the nightly deployment that runs it. A step gets missed now and then.

Path references in `ant apply` make the checklist unnecessary. If the agent file lists the skill by relative path, and the deployment names the agent the same way, the CLI pins each agent and skill reference to the version it just applied:

```yaml
# agents/drafter.md frontmatter
skills:
  - ../skills/house-style
```

```yaml
# deployments/nightly.md frontmatter
agent: ../agents/drafter.md
```

After an edit to the skill or to `drafter.md`, a single `ant apply` run updates that resource and everything that references it. The plan shows those updates for approval before anything on the Claude API changes.